A newsroom's tooling developer sets up the photo desk's Slack channel through an API call. Claude keeps waiting to be mentioned there, although the channel's JSON shows nothing stored for when it replies. A while later, the same read returns a value that she never wrote.

Both observations fit how `reply_mode` works in the Claude Tag API, a beta limited to Claude Enterprise organizations. The setting controls how Claude takes part in a channel. If a person chose a mode in Slack that isn't stored, for example before the channel was set up, that mode still applies while the API shows `null`. A later read can return the mode in place of `null`.

Here an editor had picked **Only when @-mentioned**, so the later read showed `{"type": "mention_only"}`. Her change tracker should treat a move from `null` to a mode as expected in this case.